**What happens to partial output when a Claude Code stream stalls midway**

Suppose Claude has finished a tool call or a block of text, or begun one after its thinking ended, and then data stops before the response is done. When Claude Code aborts that connection, the completed work is preserved, and the turn carries on from whichever tool calls Claude finished. Non-interactive sessions, and subagent responses in any kind of session, can differ, because Claude Code may ask Claude to continue the response first. The notice for this situation is `The response above may be incomplete`.